**Beginner question: the Claude API edits my context on the server, so my own message list never changes. How can I tell whether anything was actually removed?**

Look at the `context_management` field of the response. With context editing (beta, header `context-management-2025-06-27`), your application retains the unmodified history, and the response tells you what happened through an array named `applied_edits`.

Every entry identifies the strategy that ran through its `type` and adds statistics on the content and input tokens it cleared. This excerpt shows a response in which tool result clearing was applied:

```json
{
  "context_management": {
    "applied_edits": [
      {
        "type": "clear_tool_uses_20250919",
        "cleared_tool_uses": 8,
        "cleared_input_tokens": 50000
      }
    ]
  }
}
```

In this example, 8 tool uses were cleared, accounting for 50,000 input tokens.